**Avoiding an "N/A" growth rate on a tear sheet**

Year-over-year revenue growth for the oldest of three displayed years cannot be calculated unless the year before it is also on hand. A cell reading "N/A" would appear in its place, and readers would take that for a data gap. To prevent it, the query strategy of S&P Global's tear-sheet skill, in the anthropics/financial-services repository, has Claude retrieve 4 fiscal years of financials every time while showing just 3 of them.